A finance team lead named Daniel wants his analysts to stop clicking approval prompts all day in Cowork, but he still wants some check before Claude goes ahead. He asks the company's administrator whether such an option exists and whether it has been switched on or off.

Cowork's "Auto" permission mode fits: it lets members have Claude approve its own actions after a safety check. The mode can be enabled or disabled for the organization, and when it is disabled, members can no longer let Claude approve its own actions. The administrator can trace the history through `GET /v1/compliance/activities` in the Claude API, where the changes are recorded as `org_cowork_auto_mode_enabled` and `org_cowork_auto_mode_disabled`. Passing both values in `activity_types[]` returns the two kinds of change together. These types are separate from those for Cowork's "Act without asking" mode.